**Q: Before I put `compaction` on a request, can I check that a Claude model accepts it? I assume the beta Models API reports that somewhere.**

Your assumption is right. The beta Models API describes this with the `BetaCompactionCapability` object, which tells you whether the model accepts the top-level `compaction` request parameter. The object carries one entry per supported `compaction.type` value. It has a `summarize` entry for the summarize compaction type, plus an overall `supported` boolean.

The `summarize` entry is a `BetaCapabilitySupport` object, meaning it holds a single `supported` boolean of its own. With illustrative values, the shape looks like this:

```json
{
  "summarize": { "supported": true },
  "supported": true
}
```